A product manager at an electronics retailer is estimating how many back-end operations her team must support before a hosted shopping assistant can browse, manage a cart and answer order questions.

The shopping agent in Anthropic's commerce-agents repository, deployed on Managed Agents (beta), uses 13 storefront tools. They come from the `storefront` MCP server, the tool server that the business hosts. By name they fall into rough groups:

- Products: `search_products`, `get_product_details`
- Cart: `get_cart`, `add_to_cart`, `update_cart_item`, `remove_from_cart`
- Preferences and memory: `get_preferences`, `save_memory`, `recall_memories`
- Orders: `get_orders`, `get_order_status`
- Policies and fulfillment: `search_policies`, `get_fulfillment_options`

Because the repository's server is a reference that a deployment replaces, this list gives her the scope of the server her team will build over its own commerce data.